When a C# agent on the Claude API's beta tool runner has to ask a person before a tool acts, the check must live in the tool. Put it in the `Run` method, and have `Run` return a "user declined" result in place of doing the work. Trying to deny the call from the surrounding loop is ineffective in this SDK, since the function runs after a take-over too. The loop-level method with that limitation is `runner.PushMessages(...)`.